**Q: I'm writing a handler for code execution tool results from the Claude beta Messages API. How many kinds of content do I need to branch on?**

Three. `BetaCodeExecutionToolResultBlockContent` is a union, meaning that a value is one of several types. Its members are `BetaCodeExecutionToolResultErrorObject`, `BetaCodeExecutionResultBlock` and `BetaEncryptedCodeExecutionResultBlock`: an error, a result block, and an encrypted result block. The param counterpart, `BetaCodeExecutionToolResultBlockParamContent`, also has three members, which are `BetaCodeExecutionToolResultErrorParam`, `BetaCodeExecutionResultBlockParam` and `BetaEncryptedCodeExecutionResultBlockParam`. Watch the naming on the error case. The two result types simply gain a `Param` suffix, whereas the error type ends in `ErrorObject` in the first union and `ErrorParam` in the second.